**`thinking` blocks on Claude Fable 5.2: resend all of them**

`thinking` blocks appear in Claude Fable 5.2 responses as the record of the model's reasoning, and some of them can be empty. The Messages API rule is the same for both kinds: pass each block back on every turn, exactly as received. Migrating from Claude Fable 5 doesn't change this habit, so code should go on forwarding the blocks without editing or removing any.